Sanjay administers a Slack Enterprise Grid with the Claude app installed for the entire organization. He blocked `social-*` by name and wonders whether that suffices.

In a channel belonging to one workspace, a Claude Tag blocked pattern can be relied on only if all three hold:

- The pattern is on the **Slack** page.
- The Grid is paired with the `enterprise_` code.
- No other Claude organization is paired to a workspace in the Grid.

Sanjay can't confirm the third, so he adds two controls in each channel. He turns off **Enable Claude Tag in this channel** at the top of the channel page's **General** tab, a switch that is unavailable if the **Slack** page shows **Respond in channels**. He also runs:

```
/remove @Claude
```

A member can add Claude back. Channels shared across workspaces, or created at the Grid organization level, are handled separately.